**Q: I assign calling plans to Zoom Phone users with `phone:write:calling_plan`, so removing one should be `phone:delete:calling_plan`. Am I reading the pattern right?**

Not for removal. The Zoom plugin's granular OAuth scopes reference, in Anthropic's `knowledge-work-plugins` repository, uses a different resource name for the unassign call. Assigning a calling plan to a user is `phone:write:calling_plan` and updating a user's calling plan is `phone:update:calling_plan`, but unassigning it is `phone:delete:users_calling_plan`, with `users_` in front.

| Endpoint | Scope |
|---|---|
| Assign calling plan to a user | `phone:write:calling_plan` |
| Update user's calling plan | `phone:update:calling_plan` |
| Unassign user's calling plan | `phone:delete:users_calling_plan` |

All three are listed unsuffixed and also with `:admin` or `:master`, for example `phone:delete:users_calling_plan:admin`.